**Q: I'm new to Claude Code hooks. What can go in the JSON object a hook prints, and how is it organized?**

The object supports three kinds of fields:

- **Universal fields**, such as `continue`. Every event accepts them, though some events discard them.
- **Top-level `decision` and `reason`**, which some events use to block or to provide feedback.
- **`hookSpecificOutput`**, a nested object for events that need richer control. It requires a `hookEventName` field set to the event's name.

Here a `PostToolUse` hook uses the nested form to pass Claude a note through `additionalContext`:

```json
{
  "hookSpecificOutput": {
    "hookEventName": "PostToolUse",
    "additionalContext": "This file is generated. Edit src/schema.ts and run `bun generate` instead."
  }
}
```

A command hook prints the object to stdout and exits 0.